**Timeline: Alice Fong's Adoption of Claude in Anthropic's Corporate Finance Team**

**March 2025.** Fong joined Anthropic's corporate finance and strategy team. She describes corporate finance as the center of the finance organization, receiving everything learned by the teams that partner directly with the business, such as go-to-market finance working with sales. Its output is the narrative for the CFO and board on revenue performance, margins, cash deployment and the implications for the rest of the year. Looking back on this time, she characterizes AI tools as "mostly LLMs: great at text, not so great with numbers."

**Between her arrival and May 2026.** What pulled her in, she says, was watching Claude for Excel improve. It went from being unable to follow references across tabs to tracing a balance sheet that won't balance through multiple tabs until it finds the root cause. Her practice with an unfamiliar financial model, as of May 2026, is to have Claude summarize the key drivers and flag structural issues before she invests time in it.

**May 22, 2026.** Anthropic published her article, "How Anthropic's finance team uses Claude to shape the narrative behind the numbers." It explains how she uses Claude to keep one coherent financial narrative for the CFO and board and to free up 10 to 20 hours a week for higher-impact work. At that date she ran almost entirely on Claude Cowork projects, Claude for Excel and the Google Suite Connector, and she told readers that no elaborate stack is needed. Her advice to teams on the fence was to begin by asking Claude to read and summarize a document, then keep pushing the boundaries.